A self-employed accountant hears a friend describe asking Claude about all of her clients at once. He wants to try it and asks what he must have in place first, and where the vendor publishes more about itself.

The friend is using the Dext connector for Claude, which reads a firm's practice data from Dext, a bookkeeping automation platform. Its marketplace listing sets one requirement: "Requires a Dext practice account." Without such an account he cannot use the connector. With one, he can follow the "Add to Claude" link on the listing. The listing also makes a compliance statement, which is its own claim: "GDPR and ISO compliant - see trust.dext.com." It does not name a particular ISO standard, and it points readers to trust.dext.com for the details.